**Temporary reminders that get stripped on the next request**

*Our agent adds "stay under budget" to each request, then deletes it next turn to keep history clean. Any downside on Claude Fable 5.1?*

Two. Injecting and removing reminders edits earlier turns, which fails the Claude API's prefix check on thinking blocks and invalidates the prompt cache from the changed point onward. Use a turn-scoped system message, which the API clears once a later user message exists (Python):

```python
messages.append(
    {"role": "system", "content": "Stay under budget.", "clear_at": "next_user_message"}
)
```

This feature is in beta and needs the header `mid-conversation-system-clear-at-2026-08-21`. Add a fresh copy each turn and leave old copies untouched: once cleared, the model doesn't see them and they cost no input tokens.